Build variance is a noise source in eval hill-climbing, the loop of changing a Claude-powered app and re-running a fixed eval. It arises when the prompt being tuned feeds a stochastic generation step that produces an artifact, such as a memory store, a retrieval index or a synthesized corpus, and the eval then scores reads against that artifact. Each run of the generation step can turn out differently. This run-to-run variation belongs to the build itself, and it can be larger than the noise of scoring.